**Temporary copies in Claude's file transfers**

File transfers with connectors (beta) route files through Anthropic's servers. Anthropic keeps a temporary encrypted copy of files you send to a connected app, and it may also keep a temporary copy of some images and videos for safety scanning. Deleting your chat or session doesn't delete the scanning copy. That copy is typically deleted within two weeks, unless Anthropic needs to keep it longer for safety or legal reasons.